**`Shift+Enter` for multiline input in Claude Code**

`Shift+Enter` enters multiline input in the Claude Code prompt, and it works natively in six terminals: iTerm2, WezTerm, Ghostty, Kitty, Warp, and Windows Terminal 1.25 or later. Windows Terminal is the only entry on that list with a version condition. For a method that does not depend on the terminal, `Ctrl+J` works in any terminal without configuration.